Which converter applies depends on what came from the Model Context Protocol (MCP) server and where it is headed in the Claude API. A tool list bound for the tool runner goes through `mcpTools`. Prompt messages bound for a request's `messages` go through `mcpMessages`. A resource placed inside a message needs `mcpResourceToContent`, while one destined for a file upload needs `mcpResourceToFile`. The Anthropic TypeScript SDK exports these beta functions, which save hand-written conversion code, from the module `@anthropic-ai/sdk/helpers/beta/mcp`.

```typescript
import { mcpTools, mcpMessages } from "@anthropic-ai/sdk/helpers/beta/mcp";
```